**What's the difference between stopping on `max_tokens` and stopping on `model_context_window_exceeded`?**

They name different ceilings in the Claude Messages API. `max_tokens` means the response reached the limit that you set in the request. `model_context_window_exceeded` means that the model's context window filled up first, before your `max_tokens` value was reached.

A response that ends on the context window is still valid, but it was limited, so handle it as truncated. The value is useful because you can request the maximum possible tokens without knowing exactly how large the input is, then read `stop_reason` to learn what ended generation. Claude 4.5 and later models can return it, and earlier models need the `model-context-window-exceeded-2025-08-26` beta header. Requests that enable Resumable Messages (beta) follow that feature's steps.